**I'm a developer and assumed I'd need an API key or some kind of Google integration before Claude in Chrome could touch my Drive. What's the actual setup?**

There are no API keys to create and no integrations to configure. Claude in Chrome is a browser extension, and all paid Claude subscribers can use it. It relies on the Google Drive login that you already have, so the setup comes down to installing the extension, opening Google Drive in Chrome, and being logged in before you start the task. Once that is done, you can describe how you want the Drive organized and Claude works within your logged-in session.